**Q: I gave our custom role "Always allow" on a connector, but in Cowork people can't choose "Always allow" for the tools that write data. What did I miss?**

There is a second control at the organization level. In Cowork, whether members can set "Always allow" on write-capable connector tools also depends on the organization setting named Allow "Always allow" for connector tools. That setting is off by default, and grants in Claude Enterprise custom roles can't override it. Your role may be configured exactly as you intended, but while the organization setting stays off, no role grant will give members that choice for write tools in Cowork. Check that setting rather than editing the role again.